An architect at a logistics firm is willing to let Claude rewrite a routing module, but only if she sees the approach before a single file is created. The Code Modernization plugin's `modernize-transform` command includes a human gate for this at the end of Step 0. Claude is told to present a plan and then "stop: write no code until the user explicitly approves", using plan mode if it is available.

The plan has to cover five things: which source files are in scope, the target structure, which rules and behaviors the rewrite implements, how equivalence with the old code will be proved, and anything ambiguous that needs a human decision now. The architect can check the file list, question the proof method and answer the open points. Test writing and implementation begin only after her explicit approval.